**Q: I'm pretty new to AWS and I write Ruby. My team says we reach Claude through Bedrock. How do I send my first message?**

Start by running `bundle add anthropic` and `bundle add aws-sdk-core`. The Ruby SDK includes `Anthropic::BedrockMantleClient`, a client for `bedrock-mantle`, which is the Amazon Bedrock endpoint offering Claude's Messages API. Create it with an `aws_region`, then call `messages.create`:

```ruby
require "anthropic"

client = Anthropic::BedrockMantleClient.new(aws_region: "us-east-1")

message = client.messages.create(
  model: "anthropic.claude-opus-5-5",
  max_tokens: 1024,
  messages: [{role: "user", content: "Hello, Claude"}]
)

text_block = message.content.grep(Anthropic::Models::TextBlock).first
puts text_block.text if text_block
```

Here `anthropic.claude-opus-5-5` selects Claude Opus 5.5. Since this code passes no credentials, the client takes `AWS_BEARER_TOKEN_BEDROCK` if that variable is set and otherwise falls back to its AWS credential chain.